**How to build and check a Claude Office add-in manifest**

The claude-for-msft-365-install plugin, in Anthropic's `anthropics/financial-services` repository, configures the Claude Office add-in to call an organization's own cloud instead of Anthropic's API. Its `/claude-for-msft-365-install:manifest` command produces the manifest, the XML file an admin uploads to Microsoft 365 Admin Center.

1. Generate the file for Excel, Word and PowerPoint. Pass the host argument `office`, the output filename, and the configuration as `key=value` pairs. Here `gcp_project_id` and `gcp_region` are Vertex AI keys, and `auto_connect=0` shows users the prefilled connection form first.

```bash
node "${CLAUDE_PLUGIN_ROOT}/scripts/build-manifest.mjs" office manifest.xml \
  gcp_project_id=<value> \
  gcp_region=<value> \
  auto_connect=0 \
  ...
```

2. If Outlook is also being deployed, run the script a second time with the host argument `outlook` and the same provider keys. Include `graph_client_id`, the client ID of the organization's own Entra app, only when the organization is not using Anthropic's app through the consent URL.

```bash
node "${CLAUDE_PLUGIN_ROOT}/scripts/build-manifest.mjs" outlook manifest-outlook.xml \
  <same provider keys as above> \
  graph_client_id=<value>   # only if NOT using Anthropic's app via the consent URL
```

3. Settle the version. Once `manifest.xml` is written, the command instructs Claude to ask whether it replaces an existing deployment. For a replacement, edit `<Version>` so that its fourth segment is higher than the last deployed value. A first deployment can keep the version the template came with.

4. Validate the file.

```bash
npx --yes office-addin-manifest validate manifest.xml
```

A passing result does not guarantee that Admin Center takes the upload. If it still rejects or ignores the file, edit `manifest.xml` directly to fix the particular symptom, then run the validator again.